The `expires_at` field belongs to each enforcement action, a restriction or ban that Anthropic opens on a Claude Platform user profile. It holds the time at which the action ends by itself, or `null` if the action has no end date. When the action is a restriction and the field is set, you don't need to stop serving that end customer. A restriction of this kind might cover only some models.